**Claude Tag connectors are not personal connectors**

Claude Tag connectors, plugins and skills apply per scope, meaning a Slack channel, a workspace, or the whole organization. They are separate from the personal connectors, skills or MCP servers that an individual has set up in their own claude.ai or Claude Desktop account. The separation runs both ways: a user's personal connectors are not part of a channel's configuration, and a channel's connectors are not listed among that user's personal connectors in claude.ai.